**Reference table: who acted, and which record results**

Three kinds of actor touch an organization's data on Claude Platform: Anthropic's people, Anthropic's automated systems and the organization itself. With Access Transparency enabled, they are recorded differently in the Compliance API Activity Feed.

| Actor and action | Record |
|---|---|
| An Anthropic employee or reviewer manually views retained covered content | One `anthropic_access` activity per view |
| Model serving, a safety classifier or an abuse-detection pipeline processes content | No `anthropic_access` event |
| Automated processing initiates preservation of content | A `cmek_preserve` preservation record |
| The organization makes API calls, takes admin actions or reads the Compliance API | Standard Activity Feed event types, outside Access Transparency |

The first row rests on instrumentation: every internal Anthropic tool able to reach covered content is built to emit an event on each view. The second row holds because automated safety systems work in a secured pipeline with no interactive human access. The third row is the single exception for automation; `cmek_preserve` (CMEK means customer-managed encryption key) is the only event that automated processing can initiate.

"Covered content" in the first row has a precise meaning. It is prompt and response content sent through the Claude Messages API or Claude Code sessions, narrowed by two lists:

* the APIs and features that are eligible for zero data retention (ZDR);
* the products and platforms that the Surface eligibility table lists as covered.

Further exclusions apply on top of those lists. On Claude Platform (the Claude API), for example, Access Transparency has no record for data kept in customer-owned storage.